The solstone connector, which lets Claude work from a journal on the solstone personal journal platform, also lets Claude add to that journal. When a user asks Claude to remember something, Claude saves a note in the user's solstone journal. The trigger is the user's request, and the place the note is stored is the journal itself.